An agent that needs fast mode in Managed Agents on Claude Models on Google Cloud (Anthropic managed) has exactly one model to choose from: Claude Opus 5.5. The same model also runs fast through the Messages API on that platform. An ordinary, non-beta Messages request does it, with the `fast-mode-2026-02-01` flag left out and one setting added, `speed: "fast"`.